**A retry loop around the SDK, permitted while async calls run**

A retry loop written around the Anthropic SDK is normally advised against. Async tools on the Claude Messages API are an exception, because here it keeps the running work alive. In the sample Python loop, running out of SDK retries ends the loop and stops the slow tool's work. If that work has to last longer, catch overload and connection errors and send the request again while calls are running. Give this resending both a delay and a limit.